**Q: Our component library has grown messy over the years. What does the Design plugin's design system command do, and can it check what we already have?**

In Anthropic's Design plugin (anthropics/knowledge-work-plugins), the `/design-system` command can audit, document or extend a design system, covering its components, tokens and patterns. To check an existing library, run the audit form:

```
/design-system audit
```

The audit reviews your component library for consistency, completeness and naming conventions, and it produces a report with specific improvement recommendations. You can run `/design-system` standalone by describing your system. With the Figma MCP connected, meaning the connector between the plugin and Figma, the plugin can audit the component library through that connection.